`order_by` chooses the sort field on the Claude API's beta Get Skill Usage endpoint, `GET /v1/organizations/analytics/skills` (Claude Enterprise plan, `read:analytics` scope). It accepts `skill_name`, which is the default, `attributed_list_price`, `distinct_user_count`, `estimated_overage_spend` or `invocation_count`. An unsupported value returns 400. Sending `order_by`, or the sort direction `order` without `order_by`, also returns 400 when the request has `group_by[]` or a filter on `product`, `rbac_group_id` or `user_id`.

```http
GET /v1/organizations/analytics/skills?order_by=invocation_count
```